**Worked example: briefing Claude for a regional sales spreadsheet**

This example uses the new Claude experience, in which Claude Cowork and chat share a single entry point. That experience is arriving in stages for Pro, Max, and Ultra plans, and Team and Enterprise plans have it where Chat and Cowork unified is turned on.

A sales manager's first draft of a request reads: "Help with regional numbers." Claude gives better results when a request resembles a briefing for a colleague and covers three things: the desired outcome, the format, and the inputs. The manager rewrites it:

> "I want a spreadsheet with a tab for each region, plus a one-page summary. Deliver the summary as a Word document. Work from the sales file in my Google Drive, and compare it with current public figures for our market."

The outcome is the tabbed spreadsheet and the short summary. The format is stated as a Word document, though a slide deck or a message to paste into Slack would be equally valid choices. The inputs are named as well, and they can be any files, links, or apps that Claude should work from.

Before sending, the manager looks for a switch to enable web search and finds none. The merged experience has no web search toggle, since Claude searches the web when doing so helps.

Once the work is done, the spreadsheet and the document appear alongside the conversation, which is where files created by Claude show up.

The request also has a cost in usage. All activity with Claude counts toward the plan's usage limits, and a longer agentic task, meaning one where Claude works through multiple steps on its own, generally uses more than a quick question when it searches the web, runs code, or creates files.